Code Reviewer, part of the PR Review Toolkit plugin listed on claude.com, validates that code complies with a project's guidelines. Among the plugin's six specialized pull request review agents, it is the one whose focus area is code guidelines.